A furniture retailer's assembly-help bot runs on GKE with Workload Identity. Google is already registered with Anthropic, and the engineer now wants a complete, concrete description of "this Google account may call the Claude API as that Anthropic account" to review with a teammate.

That description is a federation rule in Workload Identity Federation (WIF):

```json
{
  "name": "gcp-inference-worker",
  "issuer_id": "fdis_...",
  "match": {
    "audience": "https://api.anthropic.com",
    "claims": {
      "sub": "104892101234567890123",
      "email": "inference-worker@my-project.iam.gserviceaccount.com"
    }
  },
  "target": {
    "type": "service_account",
    "service_account_id": "svac_..."
  },
  "workspace_id": "wrkspc_...",
  "oauth_scope": "workspace:developer",
  "token_lifetime_seconds": 600
}
```

`issuer_id` refers to the `https://accounts.google.com` issuer. The `match` block pins the audience requested from the metadata server, the Google account's numeric unique ID, and its address. `target` names the Anthropic service account. This example also sets a workspace, the `workspace:developer` scope and a 600-second token lifetime. The values go into the Claude Console wizard or to the Admin API.